The `sandbox/openshell-skills` directory, part of the `managed-agents/self-hosted-sandboxes/openshell-policy` quickstart in Anthropic's claude-quickstarts repository, contains NVIDIA OpenShell's policy advisor guide. The guide consists of two files. Both were taken from OpenShell v0.1.2 without modification, and their upstream location in NVIDIA's OpenShell repository is `crates/openshell-supervisor-process/src/skills`. OpenShell provides the sandboxes in which Claude Managed Agents sessions in this quickstart run their tools.